Thirty days of remaining validity makes a workable cutoff for scheduled certificate renewal on an MCP tunnel (Claude Platform, research preview). With that cutoff, a run on a fixed timetable changes nothing while the server certificate has over 30 days left, and renews once it does not. The default of `0` would instead renew on every run. Thirty days is `720h`, so the setting to add to `setup renew-cert` is `--renew-before=720h`.